**Confirming a work item with AWS credentials**

With AWS credentials, curl signs the request through `--aws-sigv4` and takes the access key pair through `--user`. Four headers carry the session token, workspace ID, API version and beta name.

```bash
curl https://aws-external-anthropic.$AWS_REGION.api.aws/v1/environments/$ENVIRONMENT_ID/work/$WORK_ID/ack \
    -X POST \
    --aws-sigv4 "aws:amz:$AWS_REGION:aws-external-anthropic" \
    --user "$AWS_ACCESS_KEY_ID:$AWS_SECRET_ACCESS_KEY" \
    -H "x-amz-security-token: $AWS_SESSION_TOKEN" \
    -H "anthropic-workspace-id: $ANTHROPIC_AWS_WORKSPACE_ID" \
    -H 'anthropic-version: 2026-10-21' \
    -H 'anthropic-beta: managed-agents-2026-04-01'
```

The command removes a self-hosted work item from its queue and marks it `starting`. It is the Claude Platform on AWS form of the beta Acknowledge Work endpoint, normally invoked by the environment worker in the SDKs and CLI.